**Which key controls prefix-check failures?**

A developer who wants the Claude API either to reject a request or to drop a `thinking` block after earlier history was edited needs one setting, available with the beta `thinking-binding-controls-2026-08-01`. The value `"error"` makes the edit loud, and `"drop_block"` lets the request proceed without the block. Variant or misspelled keys under `block_binding` are not documented and do not belong in production code. This partial `thinking` object shows the documented key, `block_binding.prefix_mismatch_behavior`:

```json
"thinking": {
  "block_binding": {"prefix_mismatch_behavior": "drop_block"}
}
```